**Default effort on Claude Sonnet 5.6**

The default effort level of Claude Sonnet 5.6 is `medium`. It applies to any Messages API request that sets no effort level of its own. Claude Sonnet 5.5, Claude Sonnet 5 and Claude Sonnet 4.6 defaulted to `high`, so switching from one of them lowers the level without causing any error. A developer who wants the earlier level sets effort to `high` explicitly. Another option is to test several effort levels on Claude Sonnet 5.6.